For signup workflows on a Shoptet store, Poptin's add-on can be used where it is relevant, but it is not mandatory. That claim comes from a Claude marketplace listing whose exact wording is "Poptin's add-on is optional for relevant signup workflows." The listing belongs to a plugin of ten Shoptet skills, with opt-in capture among the areas they cover, named Shoptet Sales & CRO Skills - Automations.app.